The `accuracy-check` skill is part of Analytics Agent, Atlan's plugin in the Claude marketplace. It tests the user's agent on an eval set, which is a list of questions with known answers. The skill scores the agent and explains each answer that was wrong. Its description says to use it when someone asks to test or score accuracy.